`anthropic.Anthropic().messages.create()` is the Python SDK call for the Claude Messages API. It takes `model`, `max_tokens` and `messages`, and each message's `content` can be a string or an array of blocks.

```python
import anthropic

message = anthropic.Anthropic().messages.create(
    model="claude-sonnet-5-6",
    max_tokens=1024,
    messages=[{"role": "user", "content": "Name three rivers."}],
)
print(message)
```

The result is a `message` object with the role `assistant`. It includes a `content` array of blocks, a `stop_reason` such as `end_turn`, and token counts in `usage.input_tokens` and `usage.output_tokens`.